**How does Claude Desktop on 3P choose its fallback when a model is overloaded, and can I influence the choice?**

In version 20.10192.0 or later, Claude Desktop on third-party (3P) picks up to two other Opus models and one Sonnet model from your configured model list. It prefers entries that you mark with `isFamilyDefault`, and after those it prefers the newest models, so marking entries with `isFamilyDefault` is how you steer the choice.

Any model whose context window is smaller than the one that the work uses is left out. This fallback covers overloaded or failing models in scheduled task runs, project chats, and the other chats and tasks of a project that has a project chat. Other chats, tasks, and Code sessions keep their model.